Popups Design & Copy - Automations.app is a plugin listed in the Claude marketplace. According to its listing, it takes two inputs, a website URL and a brand kit, and turns them into three outputs: popup design, popup copy, and mobile-ready HTML previews of the popups.